**Plugin feature support across platforms**

Plugin feature support across platforms is something to check while laying out a Claude plugin, the first step of building one. Chat, Cowork, and Claude Code each load different parts of a plugin. Because of that difference, a developer should confirm what each surface supports before committing to a design for the plugin.